Tomasz leads a small .NET team that wants to run long agent tasks for an insurance claims desk. Their wish list has grown: the agent should remember earlier work, several agents should cooperate, and their server should be notified of events instead of polling. He needs to know which library version covers all of it.

Claude Managed Agents is the product, and the Anthropic C# SDK gained it in steps. Version 12.13.0 (2026-04-08) added support for Claude Managed Agents. Version 12.17.0 (2026-04-23) added Managed Agents Memory, which arrived as a public beta. Version 12.20.0 (2026-05-06) added multiagents, outcomes, webhooks and vault validation. Since his list includes memory, cooperating agents and notifications, Tomasz sets 12.20.0 as the minimum version and notes that Memory was released as a public beta.